A support specialist worries that handing tasks to an AI agent will leave him knowing less than he does today. One account from Zapier runs the other way. In Anthropic's customer Q&A, AI Automation Engineer Larisa Cavallaro said that Claude Cowork, beyond analysis, had opened doors she didn't expect. She named four things she had learned: how to work with new file types, how to push code to GitLab, how to host projects on Vercel, and how to understand security standards more deeply. On the last point she was specific, saying she reached a level of understanding she didn't have after four years working in security. It is her personal report of what working with Cowork taught her.